**Q: I connected GitHub in the Claude app and added my repository. Now I'd like Claude to fix a bug, run the tests, and put up a pull request. Which button does that?**

There isn't one, because the GitHub integration only lets Claude read repository content. It can look at your file names and contents and discuss the bug with you, but changing the repository is a job for a different product. Use Claude Code when you want Claude to edit code, run commands, and open pull requests in your repository. A simple way to choose: pick the GitHub integration for questions about existing code, and pick Claude Code for all three steps you listed.